**When workplace search results disagree**

A search across chat, email and documents can return results that contradict each other. Rather than quietly choosing one version, Claude is told to show the disagreement every time. The worked example lists every conflicting item alongside its date, states which outcome the newest sources point to (REST, in a sample API decision), and mentions what the older discussion had considered (GraphQL). This instruction comes from knowledge-synthesis, a skill in the enterprise-search plugin that Anthropic publishes in its knowledge-work-plugins repository on GitHub.